**We'd love to see what people do with Claude in PowerPoint and Excel inside our existing monitoring stack. Is that possible, and is it just metadata?**

It is possible, and it is far more than metadata. Configure a custom OpenTelemetry collector endpoint and Claude for M365 exports its spans (trace records of activity) there. Anthropic's own collector gets allowlist-filtered spans, but yours skips that filter and receives the audit trail: session identifiers, surface, tool inputs and outputs, prompt content, and document references. Because of that, scope the endpoint's access controls and retention on the basis that it holds prompt and document content. The exception is a collector delivered by an administrator-managed settings document, such as Claude for Government's, which gets only the content categories that document selects.